**Retry after a refusal came back as HTTP 400. Expected?**

*First request refused, second request to another Claude model with `fallback_credit_token` attached. No answer, only a 400.*

That matches the default behavior when the token fails. In the fallback credit beta on the Messages API, the token from a refusal's `stop_details` lowers the cost of retrying on another model. If you pass it as a plain string and the API can't redeem it, the retry returns a 400 error and no answer. You have two ways forward. You can catch the 400 in your own code and step down to simpler retries, keeping in mind that a retry which doesn't continue the partial response can run and bill server tools again. Or you can send `{"token": token, "mode": "best_effort"}` to get the answer at the normal price.